**New to this. My company uses Claude through Microsoft Foundry, the Azure-hosted version. Can Claude control a web browser there, and with which model?**

Yes. The browser use tool is available on Microsoft Foundry (hosted on Azure) through the Messages API. It lets Claude read and interact with webpages, while your own application runs the browser and carries out each action Claude requests.

Seven models support it on that deployment: Claude Opus 5.5, Claude Opus 5, Claude Opus 4.8, Claude Sonnet 5.6, Claude Sonnet 5.5, Claude Sonnet 5 and Claude Haiku 5.5. With one of them selected, add an entry of type `browser_toolset_20260801` to the `tools` array and leave out `name`. Microsoft Foundry (hosted on Anthropic) is a different option with a longer model list.